**Inference profile resolution order in Claude Code on Amazon Bedrock**

The resolution order applies when Claude Code can list the inference profiles in your account. The preferred prefix, such as `eu.`, comes from your AWS region or from `ANTHROPIC_BEDROCK_REGION_PREFIX`. Each model resolves to the first of these that fits:

1. The profile with your preferred prefix.
2. Any matching profile, if the model has none with that prefix.
3. The built-in model ID with your preferred prefix, if the model has no matching profile at all.

Step 3 involves no availability check, although the startup model checks still cover the session's default models.